# Design note: a nightly job that syncs project tags

This job copies team assignments from an internal directory onto projects through the Claude Admin API's project tags endpoints, which are in beta. A tag key either takes only values on its list or takes any value, and the job handles failures by the status and by the code in `error.details.error_code`.

**Values missing from a list.** On a `400` with `tag_value_not_on_list`, the value isn't active on the list of a key that requires it. The job adds a new value and then sets the tag again. An archived value goes to an owner, who can restore it.

**Full lists.** A `400` with `too_many_listed_tag_values` means that the list holds as many active values as its limit allows. The job stops adding and notifies an owner, who can archive values in claude.ai.

**Keys that take any value.** Listing or adding values on such a key fails with a `400` and `tag_key_not_list`. For these keys the job sets the value straight on the project, with no add step.

**Locating the bad tag.** Error codes don't identify which tag in a request was at fault, so the job falls back to one tag per request. Every accepted request takes effect, which can leave a project partly tagged. The job records which tags were accepted.

**Retries.** After a `429`, the job pauses for the seconds given in `retry-after` and resends. After a `503`, it sends the request again. A `POST` that returned `503` may already have applied its change, and repeating it leaves the same result.